An integrator working for a property management firm has a token that works on several APIs. Whenever he requests calling data, though, he's told the feature isn't turned on, and he can't see why valid credentials would fail.

The message is "Zoom Phone Has Not Been Enabled", with codes `2013`/`2031`. The phone reference in the Zoom plugin for Claude (partner-built, in the anthropics/knowledge-work-plugins repository) notes that Phone endpoints can return it even when the token works for some other APIs or users. It says to verify that `account_id` is present in the Server-to-Server (S2S) token request and that the token comes from the expected account. The target users must actually have Zoom Phone entitlement, so that needs checking too. Finally, the caller or admin context needs permission for account-level Phone resources.